**Matching a need to its first TypeScript SDK version**

Reading the workspace ID out of response headers got helpers in the Anthropic TypeScript SDK on 2026-08-18, in 0.118.0. Setting a custom cap on file size goes back to 2026-05-27 and version 0.99.0. Supplying headers through the environment became possible on 2026-04-30 with 0.92.0. Token budgets and `user_profiles` were part of 0.90.0 on 2026-04-16, and the EU region for Vertex was the addition in 0.88.0 on 2026-04-10.